**Quick one: if my driver reports two tabs with the same ID, who catches it?**

The Claude API does, by rejecting the report. The beta browser toolset in the Python and TypeScript SDKs has no check for unique tab IDs, so a duplicate goes straight through. It also doesn't look at the number of tabs. For the rule that one tab is active, the SDK checks in some cases but not always.

All of this concerns the state report, which your driver supplies through `_browser_state` in Python or `browserState` in TypeScript. Since the API refuses any report that breaks the tab rules, validate IDs, tab count, and the active tab in your own driver code before returning it.